Does an agent's opening tool call stall while infrastructure gets ready? In Claude Managed Agents, a beta feature, it does not wait on the sandbox. The reason is timing: a developer may create a session first and send the user event that starts work in a later request, but setup is triggered by the earlier step. Session creation itself kicks off provisioning of the environment's sandbox.